**Recovery steps for `retries_exhausted` when workflows are involved?** *Claude Managed Agents beta, dynamic workflows. I need a runbook entry.*

A `session.status_idle` with `retries_exhausted` means that the agent gave up on an error. It can come before or after the agent read a run's ending notice (what the server sends the agent when a run ends), and the idle doesn't say which. Never record it as done.

1. If the session goes `running` again on its own, the agent is taking its turn on a notice. Wait for the next idle.
2. If it doesn't, treat this as a failed agent turn. Either send a `user.message` to let the agent go on, or read each run's result from its `workflow_run.status_ended` event.